Andy Reed, Senior Content Designer at Brex, gained independence from engineering queues through Claude Code, Anthropic's agentic coding solution. Before he used it, updating a simple string meant filing a ticket and waiting for an engineer. With Claude Code, he made pull requests (PRs) directly. In Anthropic's October 30, 2025 article on Brex, Reed said: "I don't know how I would have gotten even half my work done in the past month without Claude Code."